**Q: Is the discount for batching Claude requests only on input tokens? Our workload is mostly output, so I doubt it helps us.**

It helps output-heavy work too. The Message Batches API, which processes Messages requests asynchronously, charges 50 percent less than standard API prices on all usage. The discount covers input tokens, output tokens, and any special tokens, so the mix of your workload doesn't change the percentage.

What you give up is immediacy: a batch can take up to 24 hours. For jobs like bulk generation of product descriptions or article summaries, where nobody is waiting on each reply, batching halves the cost.